**`cache_control={"type": "ephemeral"}` as a fixed thread field**

`cache_control` at the top level of a request is one of the fixed fields of a Claude API message thread (beta): send it on every request with the value used when the thread was created. The API attaches it to the last cacheable block in that request's `messages`. Each turn therefore reads the earlier conversation from the cache and writes the new turn to it. In this Python continue request, `first` is the previous response:

```python
second = client.beta.messages.create(
    model="claude-opus-5-6",
    max_tokens=1024,
    cache_control={"type": "ephemeral"},
    messages=[{"role": "user", "content": "Can I change the delivery address?"}],
    thread={"type": "continue", "previous_message_id": first.id},
    betas=["message-threads-2026-08-12"],
)
```